**I've built an agent on Claude and now need to judge how well it does, not only watch it run. Which trace destinations mention evaluating agents?**

Amazon CloudWatch Omni and Splunk are two such options among Anthropic's OpenTelemetry tracing partners. CloudWatch Omni is for building, observing, evaluating and optimizing agents. Splunk is for observing, evaluating and securing them. Either can receive the traces that the Claude API and the Anthropic SDK generate. One setting matters for evaluation work: each destination and each SDK client has a content mode, and the default, Metadata only, leaves model prompts and responses out of spans. Full content includes them, which lets you build evals from real traces. Your observability platform then stores that content under its own access and retention settings.